**I work in survey research and I'm curious where Pacific Community Ventures draws the line. My guess is Claude extends their reach but people still interpret the feedback?**

That guess matches what Bulbul Gupta, CEO and President of Pacific Community Ventures (PCV), told Anthropic in June 2026. On the research side of the community lender's work, she said, Claude helps PCV reach many more people, but humans on PCV's team still do the analysis. Gupta separated the two tasks this way: "Reaching more people is one thing. Deciding what their feedback actually means is the part that stays with us."